A desktop support technician watches a build script run inside a sandbox on a Windows laptop and notices that the process list shows it under an account other than her own. She wants to know whether something has gone wrong.

Nothing has. On Windows, where support is alpha, Anthropic Sandbox Runtime (srt) runs the sandboxed command as a dedicated local account named `srt-sandbox`, not as the user who called it. The bundled helper `srt-win.exe` gets there in two hops. First the broker, the launching side of the helper, calls `CreateProcessWithLogonW` to start a runner process as `srt-sandbox`. Then that runner spawns the target command under a restricted token, inside a job object. The account itself is created once per machine by an elevated install step:

```powershell
npx @anthropic-ai/sandbox-runtime windows-install
```